Is an $18bn online segment really 28% of a $65bn market? Dividing the segment size by the total market size and multiplying by 100 settles it:

```
Verify: 18 ÷ 65 = 0.277 = 27.7% ≈ 28% ✓
```

The claimed share passes, because 27.7% is approximately 28%. This worked check illustrates the market share formula in the "Calculation Verification Reference", a file that the pitch-deck skill of the Pitch Agent plugin carries in Anthropic's anthropics/financial-services repository for verifying pre-calculated figures before templates are filled.